An operations engineer keeps a cURL script that sends a nightly test prompt to Claude Platform on AWS for a weather-alert service. Sometimes he runs it after signing in through SSO, and sometimes from an old server holding a permanent IAM user key. He is unsure whether both runs should send the same headers.

They should not. The `x-amz-security-token` header is required only when the AWS credentials are temporary, as with IAM roles, SSO or STS. His SSO run therefore includes it. With long-term IAM user credentials the header should be omitted, so the server's version of the script drops that line.

If he rewrites the test using an SDK client, such as `AnthropicAWS` in Python (in beta), the branching disappears. The clients decide automatically, based on where the credentials came from.